**Q: My code references `READ_MAX_BYTES` from the agent toolset module, and it stopped resolving once I moved the Anthropic Python SDK to v1. Is there an equivalent?**

Yes. The constant `anthropic.lib.tools.agent_toolset.READ_MAX_BYTES` was one of the deprecated exports that version 1 of the Anthropic Python SDK removed in the upgrade from `0.x`. Its replacement is `DEFAULT_MAX_FILE_BYTES`, which sits in the same module, so the import path stays as it was and only the name changes:

```python
# 0.x
from anthropic.lib.tools.agent_toolset import READ_MAX_BYTES

# v1
from anthropic.lib.tools.agent_toolset import DEFAULT_MAX_FILE_BYTES
```

Search your project for the old name and update each use as well as the import line.